# Configuration review: MCP servers in a third-party Claude Desktop rollout

These comments review a plan for delivering MCP servers through a bootstrap server, checked against the October 2026 Claude Desktop releases.

**Three near-identical helper scripts.** The plan gives each `managedMcpServers` entry its own `headersHelper` script. Keep one script and vary `headersHelperArgs` per entry; `envHelperArgs` does the same for `envHelper`. Both keys arrived for third-party deployments in v3.6556.1 (2026-10-22). Warn users about the prompt: from that release, approving a bootstrap-delivered remote connector with a helper showed the address receiving the helper's output, and a changed address triggered a new approval.

**A variable in a server's arguments.** One local server in Claude Code's `managed-mcp.json` puts `${VAR}` in its arguments, and the plan sets `isLocalDevMcpEnabled` to `false`. That server will be stopped. Version 3.1623.4 (2026-10-22) let a local server run only when `${VAR}` is confined to its `env` values, under that setting or under `allowedPluginMcpServers`. A variable in the command or arguments still stopped it.

**Desktop servers expected on SSH hosts.** Version 3.1623.0 (2026-10-20) stopped SSH sessions from starting a user's desktop MCP servers on a remote host whose administrator restricts servers to their own with `managed-mcp.json`. Check folder paths while there. Sessions on macOS and Linux hosts refuse to start if a folder's real location can't be reported, so begin from paths without symbolic links. Those sessions and WSL sessions also skip added folders saved as relative, `//`-prefixed, or space-edged paths.

**A stale firewall export.** Export the Setup window's allowlist again. Version 3.6556.1 added the hosts of MCP servers and plugin marketplaces delivered by a bootstrap server or the admin console, plus `hcaptcha.com` and `*.hcaptcha.com` for sign-ins on Anthropic's pages. Update checks moved to `releases.claude.com` when `bootstrapUrl` is on `config.claude.com` and `bootstrapEnabled` isn't off, even with `updateViaUpdatesHost` off.